Suppose the person who owned a design system in standalone Claude Design has since left the organization, and the design system is then moved to Claude. It does not arrive ownerless. Where the owner is still present, both the owner and the people it is shared with carry over unchanged; where the owner has departed, ownership passes to the Primary Owner.